**Q: All my open Zoho CRM leads have the exact same created time, down to the second. Does that matter for lead age in Anthropic's Small Business plugin?**

It does. The plugin's `crm-of-record.md` warns that every open lead can carry the same `Created_Time` to the second, which is a bulk-import stamp rather than leads that all arrived at once. Lead age computed from it is meaningless.

The file calls this the same trap as HubSpot's `createdate` and Shopify's `createdAt`, and states the principle: "the date a record was imported is not the date the relationship started." Skills are told to check whether the timestamps are suspiciously identical before scoring anything on age.